Claude memory keeps context between chats. On Team and Enterprise plans it is turned on for the organization under Organization settings > Capabilities, but it stays off for each person until that person switches it on under Settings > Memory. Memory isn't available with HIPAA or public-sector agreements. On Enterprise, the retention setting affects memory, so retention should be settled before memory is turned on.